Engineers triaging a break can tag both Claude and the principal engineers involved into a Slack thread, and an investment team can use a thread to work through an idea as a group. In such threads several people work with Claude simultaneously while it reads the conversation, draws on the firm's data for answers, handles longer tasks, and posts its updates there. Anthropic's guide "The AI investment firm" calls this product Claude Tag (@Claude in Slack).